**Q: I dropped two scripts into my Agent Skill's `scripts/` folder. Is that all, or do I have to tell the agent about them?**

Tell it, in two steps. First list the scripts in `SKILL.md`, each with a short description, so the agent knows they exist:

```markdown
## Available scripts

- **`scripts/validate.sh`** — Validates configuration files
- **`scripts/process.py`** — Processes input data
```

Then give workflow steps that instruct the agent to run them:

````markdown
## Workflow

1. Run the validation script:
   ```bash
   bash scripts/validate.sh "$INPUT_FILE"
   ```

2. Process the results:
   ```bash
   python3 scripts/process.py --input results.json
   ```
````

The list announces what is bundled, and the workflow supplies the order and the exact commands. All of these paths are relative to the skill directory root, and the agent resolves them automatically.